`Couldn't load settings from Cloud gateway <address>` appears when Claude Code exits at start or right after sign-in to Claude for Government (early access). Claude Code either could not reach the gateway or could not apply the settings the gateway sent, and the rest of the message says which. If it says to check the network connection, confirm that the device reaches the gateway over HTTPS on port 443, then have the user start Claude Code again. Otherwise, or if the error persists, contact your Anthropic representative.